On his first week covering for a colleague, a site reliability engineer at an online retailer wants to know which keys and buckets a user profile is already using for Claude on Google Cloud's Agent Platform. He also wants to see how each region stands before he touches anything.

The beta Claude API endpoint "Get Google-Managed Data Controls" answers both questions in one read. It returns the user profile's encryption keys and storage buckets for Claude on Google Cloud's Agent Platform, along with each region's status.

```
GET /v1/user_profiles/{user_profile_id}/providers/google/data_controls
```

He replaces `{user_profile_id}` with the ID of the profile he is inspecting. Because the status comes back per region, he can tell one region's state from another's. Changes go through a POST to the same path.